Tomasz, a freelance developer, starts the overlay mode in his Zoom app and draws a frame on the user's video straight away. Nothing appears, and no error message explains why.

The browser behind each mode of the Zoom Apps Layers API explains this, according to the partner-built Zoom plugin for Claude. Immersive mode, which controls the whole meeting view, runs in a standard WebView. Camera mode, which overlays the user's own feed, runs in CEF (Chromium Embedded Framework), and CEF has an initialization delay. Drawing too early fails silently. The plugin's quick start puts the draw calls inside an `onRenderedAppOpened` listener, and it also offers a retry with exponential backoff:

```javascript
async function drawWithRetry(drawFn, maxRetries = 5) {
  for (let i = 0; i < maxRetries; i++) {
    try {
      await drawFn();
      return;
    } catch (error) {
      if (i === maxRetries - 1) throw error;
      await new Promise(r => setTimeout(r, 200 * Math.pow(2, i)));
    }
  }
}
```